Risk tolerance, resource constraints and readiness for autonomous systems are the three things that Anthropic says will shape how a given organization implements AI agents. General frameworks and patterns supply a solid foundation in Anthropic's view, while the particular implementation depends on those organizational factors. This caveat comes in the closing chapter of Anthropic's guide "Building effective AI agents," which applies it to the frameworks and patterns the guide covers.